**I'm writing a thin client wrapper for the Compliance API. Which request headers does the Code Artifact version download declare, and which can I skip?**

Download Code Artifact Version Content (`GET /v1/compliance/apps/code/artifacts/{artifact_id}/versions/{version_id}`) declares two request headers, both strings. `anthropic-version` carries no optional marking, so have your wrapper send it on every call. `x-api-key` is marked optional.

A request that omits `x-api-key` can carry the Compliance API key as a Bearer token in the `Authorization` header. In curl, that pair of headers looks like this:

```bash
-H 'anthropic-version: 2026-10-21' \
-H "Authorization: Bearer $ANTHROPIC_COMPLIANCE_API_KEY"
```

In your wrapper's signature, model `anthropic-version` as a mandatory string and `x-api-key` as an optional one.